The alerts monitoring part of `incident-investigate`, a skill in the claude-tag-oncall plugin for Claude Tag (@Claude in Slack), does two things beyond sorting an alert feed. Where team policy allows, it drafts fixes for bad alert rules and leaves them for a person. It also offers an optional morning review, run on a schedule, of the alerts that nobody answered.